Claude Code 0.2.49 renamed the scopes used for MCP servers in Anthropic's terminal coding tool. The scope previously called "project" became "local", and the scope previously called "global" became "user". The name "project" did not stay unused for long: the following listed release, 0.2.50, introduced a new scope under that name, which allowed MCP servers to be added to .mcp.json files.